The agent ID of a public channel shared inside an Enterprise Grid isn't exclusive to that channel in Claude Tag. Once the channel is shared, other sessions can use the same agent ID, for example sessions in other public channels shared the same way. A federated-access rule pinned to that agent's subject, the identifier in its identity token, accepts tokens from all of those sessions.